An integration that worked last month now acts differently, and the maintenance developer at a small software agency has to explain to the client what might have shifted. The Zoom plugin's Contact Center troubleshooting guide, "Common Drift and Breaks", covers behavior that changed after a release and gives three likely causes. A minimum version enforcement date may have been reached. A deprecated callback may have been removed or changed. Or new SDK defaults in channel behavior may now apply. Each is a possibility to test rather than a confirmed reason, so her note to the client lists version enforcement, deprecated callbacks and new defaults as the candidates. The guide belongs to the Zoom plugin, a partner-built Claude plugin published in the GitHub repository anthropics/knowledge-work-plugins.